Pairing `defer_loading` with prompt caching splits a Claude API tool list into two groups. A small group is always loaded and cached from the first turn. The deferred group stays out of the system-prompt prefix until the model discovers a tool through tool search, which appends the definition to the conversation history. The toolset available to the model can grow as needed while the same cache hit holds on every turn.